**Trying out self-hosted Claude Managed Agents: where does that start?**
*I'm new to this and want to run the agent server on our own infrastructure. I assumed having a Claude Console login meant I could just begin.*

Access to self-hosted Claude Managed Agents has to be requested, and the request goes to your Anthropic account team. Contact them first. It's also possible that you already belong to a Claude Console organization that has access. In that case, sign in to the Claude Console at https://platform.claude.com and switch to that organization, since access is tied to the organization you're working in.